To learn a building's hours or which days it is closed, a user of the Robin workplace platform can ask Claude in plain language. Office locations and floors can be looked up the same way, and a name is enough for Claude to find a person, a desk or a space. These lookups are offered by the Claude marketplace integration titled Robin (Workplace).